Some tools have no way to send an access token, and some automated jobs must invite, change, or remove admins. Both run into a default of Claude Console organizations: no API key may perform the Admin API's sensitive actions (calls affecting access, protections, or data location). An admin who faces either case can turn on the exception for API keys, which lets keys perform these actions within certain limits.